**Q: If I send no `thinking` parameter to Claude Mythos Preview, what mode do I get? And how would I ask for extended thinking?**

With `thinking` unspecified, Claude Mythos Preview defaults to adaptive mode, so omitting the parameter still gives you a model that thinks. For extended thinking, set `thinking.type` to `"enabled"` and include `budget_tokens` with it.

The Claude API states both points in the 400 `invalid_request_error` that it returns when Claude Mythos Preview receives `"disabled"`: "Thinking defaults to adaptive mode when not specified; use "thinking.type.enabled" with "budget_tokens" for extended thinking."

Turning thinking off isn't among the choices, since Claude Mythos Preview always thinks. To keep its thinking down, omit `thinking` and choose a lower level for `output_config.effort`.